**New to this: what scopes exist for signing in with Claude, and can I ask for `profile` by itself?**

`profile` can't stand alone, because it needs `openid`, and the same goes for `email`. Signing in with Claude (in beta) has four scopes, all available to both client types:

- `openid` gives an ID token that identifies the person who signed in.
- `email` adds the person's email address to the ID token and needs `openid`.
- `profile` adds the person's name to the ID token and needs `openid`.
- `offline_access` gives a refresh token, once **Offline access** is turned on in the app's **Permissions** tab.

To get someone's name, request `openid profile`.